Finish setup, the last stage of applying from a vendor's link in Anthropic's Verification Portal, splits into two paths, and an approved company follows the one that fits its need. The data retention exemption, which runs Covered Models (the models that require data retention) under the vendor's Legacy zero data retention, has no terms to accept. Turning on Enterprise Frontier Safeguards (EFS, in beta) does: the company confirms the program requirements and accepts the terms in the portal.